Python applications that call Claude Opus 5.6 need a branch for the case in which the model's safety classifiers decline a request. The signal arrives on the object returned by `client.messages.create`, so a single `if` statement after the call catches it:

```python
response = client.messages.create(...)

if response.stop_reason == "refusal":
    # Handle refusal appropriately
    pass
```

Replace `pass` with the application's response to a refusal, such as a retry on a permitted fallback model like `claude-opus-5-5`. The field under test is `stop_reason`, and the value that identifies a decline is `"refusal"`.